**Q: I'm product counsel, and half my week is product managers pinging me with "can we do this?" while the other half is launch reviews. Is there anything in Claude for that?**

The Product Legal plugin for Claude covers both halves. It triages "can we do this?" questions, and it reviews launches against your own framework. Anthropic calls the plugin "the connective tissue between a Product Review Doc and a launch." Two more functions are listed for it: Product Legal checks marketing claims for substantiation, and it learns what actually blocks a launch at your company. It appears among the practice-area plugins in Anthropic's Claude for the legal industry guide.